Getting an English summary of API call results required no explanation of the response's schema, meaning its data structure, in the experience of Stairwell's team. They pasted the results into Claude and asked, "Can you summarize this in English?" The verdict that Claude does "a really good job" came from Ben Smith, VP of Engineering at the cybersecurity company Stairwell, quoted in Anthropic's case study.